**"System card" and "system prompt" for Claude Haiku 5.5: two names for one document?**

No, they are different publications from Anthropic. The system card is where the safety evaluations and the deployment decisions for Claude Haiku 5.5 are recorded. You can find it at https://www.anthropic.com/document/claude-haiku-5-5-system-card.

The published system prompt, by contrast, is the prompt that Claude Haiku 5.5 uses on claude.ai and the Claude apps. So when someone asks how the model was evaluated for safety, or what Anthropic decided about deploying it, send them the system card. When they want to see the instructions used in Anthropic's apps, send them the system prompt.